`instructions` is one of the Claude Tag settings that shape how Claude behaves in a Slack channel. Passing `None` for it in a Python channel update clears the channel's own instructions. The response then contains no instructions, and only the inherited ones apply. The Claude Tag API is in beta and serves Claude Enterprise organizations only.

```python
client = anthropic.Anthropic()

channel = client.beta.organization.claude_tag.slack_channels.update(
    "slch_011CZkZmRt4vNq8sHbYw2KdX",
    settings={"instructions": None},
)

print(channel.settings.instructions)
```